**Q: When I set `betas` on `anthropic_beta_bedrock_agent`, I assume it replaces the beta values the Anthropic Terraform provider would otherwise send. So I need to repeat the Managed Agents one myself?**

No, `betas` adds values and replaces nothing. This optional argument is a List of String, and its entries go into the `anthropic-beta` header. The value `managed-agents-2026-04-01` is always sent, whether you list it or not, and the values in the provider's own `betas` setting are sent as well. So when this data source retrieves a Managed Agents agent on Amazon Bedrock, the header carries all three sets together.

```hcl
data "anthropic_beta_bedrock_agent" "example" {
  agent_id = "<agent ID>"
  betas    = ["<beta value>"]
}
```